**What actually halts cloud scheduled runs in Claude Enterprise, given that the IP allowlist doesn't?**

The beta IP allowlist leaves a blocked user's cloud scheduled tasks starting new runs, so stopping them takes a separate step that depends on scope.

For one user, either remove them from the organization or take away any custom roles that give them the scheduled tasks permission.

For every member, an owner can turn off the **Scheduled tasks** setting. In claude.ai, open **Organization settings**, go to the Capabilities settings page (https://claude.ai/admin-settings/capabilities), and find the setting in the **Remote sessions** section. One exception remains: scheduled tasks that belong to Claude in Slack can keep running.